**Tracing a Claude answer to a sentence in plain text**

The answer "blue" can be traced to its origin when a plain text document reading "The grass is green. The sky is blue." is sent to the Claude API with citations enabled. The first sentence, with its trailing space, occupies 0 to 20, so the supporting sentence begins at 20 and ends at 36.

```json
{
  "type": "text",
  "text": "blue",
  "citations": [
    {
      "type": "char_location",
      "cited_text": "The sky is blue.",
      "document_index": 0,
      "document_title": "My Document",
      "start_char_index": 20,
      "end_char_index": 36
    }
  ]
}
```

Entries of this character-range shape in a text block's `citations` list have the type `char_location`.